A consultant diagramming a client's workflows can't find where the step that hooks up unsupported systems belongs, or how to judge whether it is working. In Anthropic's Claude for Manufacturing plugin, a reference implementation in the anthropics/claude-plugins-official repository, that step is the custom-connector skill, and it is not part of any chain. The plugin has five named chains of skills, and custom-connector sits outside all of them by design, as the `onboarding` skill does. It is a utility that widens what every other skill can reach, so the consultant can draw it beside the chains instead of inside one. Two metrics are given for it: systems reachable per customer, and time to first data from an unsupported system.